**Q: I manage Claude Tag for my team's Slack channel. Can I save a secret reference myself, and will it work in all our sessions?**

No on both counts. A secret reference is a credential saved as `secret:<id>`, with the value kept on the self-hosted Agent Proxy's side. Saving one takes organization-wide permission to manage Claude Tag, the Slack integration. Permission for one Slack channel isn't enough.

Seeing the **Use secret references from your self-hosted agent proxy** checkbox on the custom connector form takes a wider permission still: permission to manage your whole organization. Ask someone who has it to save the credential.

Once saved, the reference works only for sessions that go through a self-hosted Agent Proxy.